`--tunnel-id` tells `setup init`, the initialization command for MCP tunnels on Claude Platform (research preview), which existing tunnel to attach to. Its value is a tunnel ID of the form `tnl_...`, and the command also reads it from the `TUNNEL_ID` environment variable. The flag has no default. Omitting it creates a new tunnel, except that a tunnel ID already stored in the output destination is reused when the command is run again.